**Q: First day trying Claude Managed Agents on the Claude API. I was told to "just log in with the CLI." What are the actual steps?**

There are three. First, have a Claude Console account: sign up at https://platform.claude.com/ or sign in to the one you already have. Second, install Anthropic's CLI, which is called `ant`. Third, run the login command:

```bash
ant auth login
```

Your browser opens at that point. On your first sign-in you select an organization, if you belong to more than one, and after that a workspace. From then on the SDK and the CLI use those credentials automatically unless `ANTHROPIC_API_KEY` is set. Claude Managed Agents itself is in beta.